`pr-review-crew` is the full pull request review app in the anthropics/claude-quickstarts GitHub repository, at https://github.com/anthropics/claude-quickstarts/tree/main/pr-review-crew. It includes triage, a skeptic, review, repair and a GitHub Actions workflow. The Claude Cookbooks recipe "Unblocking code review with the Claude Agent SDK" points to it as the complete application behind the notebook's three steps of finding, proving and fixing bugs.